The deprecation of Claude Opus 4.1 was announced by Anthropic on June 5, 2026. It covered the model with the ID `claude-opus-4-1-20250805` and scheduled its retirement on the Claude API for August 5, 2026, two months after the announcement. For applications that called this model, the recommended migration target was Claude Opus 4.8, whose model ID is `claude-opus-4-8`.